**Stages of an agent program in financial services**

Anthropic's article "Building AI agents for financial services," dated October 30, 2025, lays out a progression from first deployment to complex work. It attaches no durations to the stages.

**Day one.** Observability and traceability go into the agentic solution at the outset. The article's reasoning is that they help with troubleshooting and are definitely needed from a regulatory perspective.

**First deployments.** Each early agent handles one straightforward task, for example monitoring compliance deadlines, classifying documents, or flagging transaction patterns that look unusual. Human judgment stays in the loop. Teams learn agent capabilities, limitation patterns, and integration requirements, while technical staff practice fine-tuning prompts and monitoring systems ahead of higher-risk use cases.

**Scaling.** The article calls the move from point solutions, meaning one-off fixes for individual problems, to shared infrastructure serving multiple departments the key to this stage. A document processing capability illustrates it: one AI system that automates bank reconciliations and invoice processing can also help compliance teams analyze regulatory documents and support various departments with financial data extraction.

**Complex use cases.** The observability and human-in-the-loop mechanisms built earlier become even more critical as complexity increases. The article lists four needs at this stage:

- comprehensive audit trails that track every agent decision and data source used, for review and regulatory compliance
- real-time monitoring that detects edge cases or uncertain scenarios calling for human judgment
- escalation protocols that automatically send complex cases to the appropriate specialists based on clear criteria
- performance metrics that capture business outcomes and workflow integration success, not only technical accuracy